**"What can I stop doing?"**

"What can I stop doing?" is the question that Anthropic's agent harness design article says should guide the pruning of an application's structure and boundaries over time. An agent harness is the loop, tools, context management and guardrails around a model. The article argues that assumptions about what Claude can't do must be re-tested with each step change in its capability. It also says that dead weight in a harness should be removed, because it can bottleneck Claude's performance.